The 128 MB request size limit for the Messages API and the Token Counting API on the native Claude API has a practical effect, according to Anthropic: long agent conversations, and requests that carry many images or documents, are less likely to need trimming first. Trimming here means cutting content out of a request so that it fits under the size limit before it is sent. The earlier limit was 32 MB.